**The check title "Cannot tell who wrote this change"**

**Cannot tell who wrote this change** is a title that the **Claude Approvals** check can show on a GitHub pull request. The title is the approval status printed beside the check's name. This one can come up with a policy rule that uses `"!pr/authors"`, which has a seat that excludes authors, for example on a pull request from a fork or an outside contributor. When you see it, open the check's summary and follow the steps that Claude Approvals gives there.